Step 3 of the `claude-for-msft-365-install` setup wizard splits the Claude Office add-in's settings into org-wide and per-user values. It tells Claude to ask the admin concrete questions rather than leave the mapping to them. For a gateway: one URL for everyone, and one token or a token per user? For Vertex: the same project and region, or a different region for some users for data residency? For Bedrock: one role, or team-specific roles? If nothing varies, everything goes in the manifest and per-user config (Step 5) is skipped. Otherwise the unique key goes to Step 5 and the rest to the manifest.